Steps 2, 3 and 4 of the no-gap procedure for a Claude Enterprise MCP tunnel on Docker Compose each end in a checkpoint on the new Compose project, which runs beside the first one. Step 2 needs `mcp-proxy listening` in the `mcp-proxy` log. Step 3 needs `relay authenticated` in the `tunnel-client` log, with no `at capacity` line. Step 4 needs `request completed` with status `200` or `202` in the `mcp-proxy` log and no failed tool call. Only then is the first project stopped.